**Decision guide: what to do with each `stop_reason` in Claude's structured outputs**

Structured outputs is the Claude API feature in which a JSON schema is sent in `output_config` and the reply follows it. The guarantee has limits. A finished reply from Claude Opus 5 (`claude-opus-5`) matches the schema, but a reply can end early, and models later than Claude 5.5 might return a reply that departs from the schema. The `stop_reason` value in the API response says why Claude stopped, and it decides the app's next move.

**Is it `end_turn`?** Claude completed the reply. Use the JSON.

**Is it `max_tokens`?** The request's `max_tokens` value caps how much Claude can think and write, and Claude reached that cap. The JSON may end partway through a value, as in this repair ticket:

```plaintext
{
  "unit": "4B",
  "trade": "plumbing",
  "urgent": true,
  "summary": "The pipe under the
```

Send the request again with a higher limit.

**Is it `refusal`?** Claude declined to reply. Route the request to a person.

**Is it `schema_enforcement_failed`?** The reply did not follow the schema. Either retry a single time or have a person handle the request.

**Is it anything else?** Claude stopped for some other reason, and the JSON should not be used.

Of these five outcomes, only `end_turn` leads to parsing. Two outcomes allow an automatic retry, and they differ: `max_tokens` calls for a larger limit, while `schema_enforcement_failed` calls for trying once more. For `refusal`, the action is a human handoff with no retry step.